A plant manager reads that a job fits the schedule, but she knows two operators are off next month. She wonders whether the assessment took people into account or only machines.

Under the quote-build skill in Anthropic's Claude for Manufacturing plugin, Claude's report should tell her. The instruction is to "name what was checked and what was not" in the load check, which compares a job's added hours with work already committed. The skill's own example is her situation: a check that looked at machine hours but could not see labour availability should say so. Its reasoning is that this disclosure is the difference between a caveat the estimator can weigh and a promise they cannot. With the gap stated, the manager can apply what she knows about staffing before the quote goes out.